A team hoping to cut its Claude API bill by having stale tool uses or thinking cleared automatically may see spending rise. Every pass that removes content also rewrites the conversation held in the prompt cache, undermining caching, and the run Anthropic measured for its platform docs ended with costs exceeding savings. The feature that does this clearing, context editing, is meant for freeing space in the context window.